After a reorganization, Ingrid's agency deactivated one of its Claude for Government organizations and moved another to a different billing account. Reviewing usage for the months around the change, she is surprised to find the closed organization still listed and the moved one shown under its new account for earlier dates.

Both are how the **Analytics** page in the tenant admin portal (in beta) works. Deactivated organizations appear in the list alongside the others, and their usage counts in the totals. If Ingrid wants the totals without the deactivated one, she can clear its checkbox in the **Organizations** list and click **Apply**.

The billing account shown for each organization is the one it uses today. It does not reflect the account the organization may have used during the dates in the range.